**Showing before and after for an attestation edit**

*I want a row that reads "old value, new value, ends on" for each Security posture attestation event in the Compliance API Activity Feed. Will every event fill all three columns?*

No, plan for blanks. On an `org_security_control_attestation_updated` activity, the old value comes from `previous_status`, which is `completed`, `accepted_risk` or `control_failed`. It is absent when `action` is `attested`, because the control had no attestation before.

The end date comes from `review_date`, an ISO 8601 date giving the UTC day on which the attestation is due to end. It is absent if the attestation was saved with no end date or was cleared. The new value, `status`, is also absent on a cleared attestation.